When a recruiting agency fills a position, the Slack channel for that search goes quiet. A developer proposes a button labeled "Detach Claude" and assumes that recruiters can reattach it later, with everything Claude remembered, if the hire falls through.

That assumption is wrong. The button would remove the channel from Claude Tag, the product in which Claude answers mentions in Slack threads. Removal deletes two things belonging to that channel: its sessions and its memory. It can't be undone, so nothing brings them back afterward.

The developer is working with the Claude Tag API, a beta available only to Claude Enterprise organizations. Because the action is permanent, the button should state what gets deleted and ask for confirmation, and recruiters should press it only once they are sure the search won't reopen.